Adding another Claude Platform workspace won't raise the number of MCP tunnels you can run. Six active tunnels in one workspace plus four in a second already reach the organization-wide cap of 10, although each tunnel was created in its own workspace. Managing those tunnels also calls for something other than an API key, namely an access token obtained through Workload Identity Federation that has `workspace:manage_tunnels`.